Sana often typed quick checks herself beside Claude's analysis in the standalone Claude Science app. Those snippets aren't in her projects now that she has added them to Claude.

Code typed in a chat's **Notebook**, and what it printed, doesn't come over. The one exception is code that is part of the record of how a saved file was made. If she still has access to the standalone app, she can keep a copy: open the chat's menu, choose **View notebook**, then select **.ipynb**. The download is a zip file, and its notebooks don't include plots. The export covers one chat, so she repeats it for every chat whose Notebook code she wants to keep.